**Pointing Office at a Microsoft Foundry resource**

A manufacturer already has a Claude model deployed in Microsoft Foundry (formerly Azure AI Foundry). Its Microsoft 365 administrator wants planners to use it from Excel and asks what the setup will build, and whether planners can sign in as themselves instead of relying on the resource's key.

The Foundry direct path of Claude for M365 fits: the add-in calls the Foundry resource directly. For this path, `/claude-for-msft-365-install:setup`, the wizard of the `claude-for-msft-365-install` plugin, provisions no cloud resources. It captures two values, `azure_resource_name` and `azure_api_key`, and generates the add-in manifest, the XML file that configures the add-in.

Signing in with each user's Microsoft Entra ID token is the keyless option, and it takes an extra step. After the wizard finishes, the administrator adds the keyless sign-in parameters to the generated manifest.